Meetings, bots, chat, phone, contact center and virtual agent workflows are all areas in which a developer might need a focused Zoom implementation. Help with building for any of those six comes from a plugin of `SKILL.md`-based workflows kept at `partner-built/zoom-plugin` in anthropics/knowledge-work-plugins, known as the Zoom Plugin.